**Q: We only want to block the mods our users install in Claude Code. Is `allowManagedHooksOnly` the right switch, or does it take out more than that?**

It takes out more. Mods are plugins whose code registers hooks, and setting `allowManagedHooksOnly` to `true` in managed settings blocks all of the following:

- user, project, and local hooks
- hooks and mods from installed plugins that managed settings don't force-enable
- hooks declared in agent frontmatter

Mods built into Claude Code are not affected and keep running. For your goal of blocking only users' mods, set `allowManagedModsOnly` instead. Reach for `allowManagedHooksOnly` when you want hook execution limited to what your organization deploys.